Deep linking to the Zoom app is an alternative to embedding the Zoom SDK, described in the Zoom plugin's SDK Size Optimization guide. The app opens a `zoomus://zoom.us/join?confno=` URL with the meeting number appended, and the meeting runs in the native Zoom app. It has zero SDK size impact, but the Zoom app must be installed and the user experience is less integrated.

```swift
// iOS
if let url = URL(string: "zoomus://zoom.us/join?confno=\(meetingNumber)") {
    UIApplication.shared.open(url)
}
```

```kotlin
// Android
val intent = Intent(Intent.ACTION_VIEW, 
    Uri.parse("zoomus://zoom.us/join?confno=$meetingNumber"))
startActivity(intent)
```